**The Files API and the `files-api-2025-04-14` header**

Anthropic's Files API accepts uploads that Claude Managed Agents uses as rubric files and as inputs. An upload is made with:

```
POST /v1/files
```

The API has left beta, which means the `files-api-2025-04-14` header is no longer required. Code that still sends the header does not break. Those requests continue to work, but they receive the older response shapes.